**Doesn't tool search wreck prompt caching?**

*I've avoided the Claude API's tool search tool because I know that changing the tool list invalidates the cache. If Claude discovers new tools partway through, surely I lose my cached prefix?*

You keep it. Your starting point is correct: editing the `tools` parameter alters the very front of the prompt prefix and invalidates the whole cache. The tool search tool, the server-side tool that lets Claude discover tools from a large library without loading every definition, does not work by replacement. The schemas that Claude discovers are appended to the request instead of being swapped in for existing ones. Because they are appended, the prompt cache is preserved.